A developer adds `max_tokens: 0` and one request-level `cache_control` field to a Claude API call, expecting the system prompt to be ready for users, but their later requests never read the entry. The cause is breakpoint placement. A request-level field turns on automatic caching, which marks the final block, and in a pre-warm that block is the throwaway user message. The entry is therefore tied to text that real requests do not contain. The fix is an explicit cache breakpoint: block-level `cache_control` on the content that real requests share.